`type: "enabled"` is the switch that the advisor and dynamic workflows share in Claude Managed Agents. Each feature has its own key inside the agent's `multiagent` object, and each key takes that value:

```
advisor: {type: "enabled", model}
workflows: {type: "enabled"}
```

The advisor is a model that a session consults mid-turn, so its entry also carries `model`. Dynamic workflows let the agent run many agents in phases as a background run, and that entry is written with `type` alone.